If members of a Claude Enterprise organization lose access to formerly public projects they were never added to, and nobody can make new projects public, that is the effect of switching off "Public projects". The change converts all existing public projects to private. Members can still share a project with named people or with groups, although group sharing is a beta feature and organizations may see different levels of granularity.